**I'm new to reporting on Claude Code usage. How do I know the figures I send upward match what developers are really doing, and does the Google Cloud ROI webinar touch on that?**

The webinar "How to control costs and show ROI for Claude Code on Google Cloud" lists data accuracy as one of the things viewers learn. It covers keeping cost and access data accurate at the infrastructure level. The stated purpose is that the numbers a team reports reflect what is happening across every developer's session. The webinar's broader aim is a business case for Claude Code that holds up under scrutiny, built from data that the Claude apps gateway on Google Cloud produces.